Daniel clones a research-chat demo on his laptop, expecting the answer to appear word by word. Before blaming his code, he wants to know what that behavior depends on.

For the Chat SDK × Claude Managed Agents quickstart in anthropics/claude-quickstarts, two conditions apply. The first is the library version: the project needs `@anthropic-ai/sdk` 1.0 or later, because it relies on `event_deltas` (the token previews on the session event stream) and on `accumulateManagedAgentsEvent`. The second is outside the code. Streaming is gated per organization while the 2026-07-01 update rolls out, so whether previews stream also depends on Daniel's org.

He should confirm that the installed SDK is at least 1.0, then read the part of the project's `skill.md` titled "Token previews are gated per org".